**Thinking blocks in a tool-use conversation**

Thinking blocks, meaning content blocks of type `thinking` or `redacted_thinking`, can appear in an assistant message on the Claude API. During tool use, an application sends Claude's most recent assistant message back when it continues the conversation after a tool call. The blocks of these two types in that latest message cannot be modified. A request that returns them in altered form fails with HTTP status 400 and the error type `invalid_request_error`. The whole assistant message should go back unchanged, with the `tool_result` appended after it.